A greenhouse has a meeting computer that nobody sits at, and agronomists who dial in ask to aim its camera at different plant beds. With no one present to click yes, the technician wants the app to answer for itself.

The `CameraControlManager` example in the Zoom plugin's Meeting SDK guide does this. Incoming requests to control the local camera arrive in `onCameraControlRequestReceived(userId, requestType, pHandler)`, a callback of `IMeetingVideoCtrlEvent`. The example auto-approves by calling `pHandler->Approve()` when the type is `CameraControlRequestType_RequestControl`.

```cpp
void onCameraControlRequestReceived(unsigned int userId,
                                    CameraControlRequestType requestType,
                                    ICameraControlRequestHandler* pHandler) override {
    // Auto-approve camera control requests
    if (requestType == CameraControlRequestType_RequestControl) {
        pHandler->Approve();
    }
}
```

The type check matters because the same callback also carries `CameraControlRequestType_GiveUpControl`, which means a user released control of the camera. An app that wants to refuse a request calls `pHandler->Decline()` instead.